Channel managers don't prevent a Slack channel from being removed from Claude Tag, and neither do the channel's plugins or skills. In the Claude Tag API (beta, for Claude Enterprise organizations only), a removal request isn't stopped by any of the three. It is stopped when the channel is a group direct message, has certain settings that an owner manages in claude.ai, or, for most organizations, has Claude on. It also removes nothing when the API can't read the settings for checking whether Claude is on.